"Search and Process" is a pattern for Claude Code plugin commands described in tool-usage.md, a reference file of the mcp-integration skill in the plugin-dev toolkit (repository anthropics/claude-plugins-official). It structures a command around one search tool from a Model Context Protocol (MCP) server and has four steps. Search calls that tool with filters. Filter narrows the results locally, but only if needed. Transform processes each result. Present formats the output and displays it to the user. The guide writes the pattern with the example tool `mcp__plugin_api_server__search`:

```markdown
Steps:
1. **Search**: mcp__plugin_api_server__search with filters
2. **Filter**: Apply additional local filtering if needed
3. **Transform**: Process each result
4. **Present**: Format and display to user
```